**I never gave Claude a shell tool, only mouse and keyboard. So it can't execute commands, correct?**

It can if the desktop offers a place to type them. In the computer toolset (beta, Python and TypeScript Claude SDKs), when a terminal, run dialog, or launcher has keyboard focus, the `type`, `key`, and `hold_key` tools run whatever Claude types. A click can also start a program.

Leave terminals, run dialogs, and launchers off the desktop unless the task needs one. When it does, take two measures together. Have a person approve keyboard input and clicks, which you arrange in `confirm`, the approval callable that you pass to your driver. Also isolate the desktop so that a command can reach no further than the task needs.